A ticket in a catering-logistics vendor's queue holds a Google Cloud key name, submitted by someone nobody on the account team recognizes. A developer figures Anthropic will reject it if it isn't the caterer's.

Anthropic does no such check. Under Enterprise Frontier Safeguards (EFS), a beta feature of Claude Platform, confirming who owns a customer's key falls to the vendor. The stakes are concrete: whoever owns the key controls the encryption of that customer's data, and attaching a key to a workspace is permanent.

Before adding the key, the vendor looks at the Google Cloud project in the submitted value and confirms that it belongs to the caterer. The same check applies to an AWS account or an Azure tenant. The confirmation comes from the vendor's own records or from a contact it already trusts.